**The boundaries of Claude Tag domain entries**

A domain entry in a Claude Tag Bundle allows or blocks Claude's network requests to named hosts, and Claude Enterprise organizations can manage these entries through the beta Claude Tag API (beta header `experimental-claude-tag-2026-10-21`). Four conditions shape what that control covers: the path a request takes, the organization, the Bundle, and timing.

*The path.* Entries depend on Agent Proxy, the network layer of Claude Tag. When Claude runs a command such as `curl` against `status.example.com`, Agent Proxy passes the request if an allow entry matches it and refuses it if a block entry does. An environment is the sandbox in which Claude works, and one that is self-hosted might route around Agent Proxy. A team on a self-hosted environment should not assume that its entries govern Claude's traffic there.

*The organization.* Not every Enterprise organization may write entries. A group known as organizations with restricted changes can't add or update them, and those that store data outside the US belong to that group.

*The Bundle.* Even in an unrestricted organization, some Bundles are beyond the API's reach and change only in claude.ai. The Bundle attached by an on-call setup is one of them, so a script that edits entries across many Bundles has to leave it to someone working in claude.ai.

*The timing.* When a change does go through, it spreads quickly and reaches conversations that are already open. New Slack threads and existing ones both receive it in about a minute. A block added while Claude is partway through a task in a thread can therefore start refusing that task's requests.